# How to publish server-managed settings for Claude Code

Server-managed settings are an organization-wide Claude Code configuration that clients download from Anthropic's servers.

**Before you start**, confirm that your organization has a Claude for Teams or Claude for Enterprise plan, that you are its Owner or Primary Owner (the roles that can view and edit the configuration), and that `api.anthropic.com` is reachable over the network.

**Step 1: Open the page.** In the claude.ai console, go to Organization settings > Claude Code > Managed settings, at https://claude.ai/admin-settings/claude-code. If the page tells you that you don't have access, an Owner or Primary Owner of your Team or Enterprise organization has to make the change.

**Step 2: Enter the configuration as JSON.** The settings available in Claude Code's `settings.json` are supported, including hooks, environment variables, and managed-only settings. The exception is a short list of settings restricted to OS-level policy delivery. This configuration uses a managed-only setting to limit which permission rules from developers' own settings apply:

```json
{
  "allowManagedPermissionRulesOnly": true
}
```

**Step 3: Save.** The editor sometimes flags a valid setting with `Errors detected in schema`, because its schema can lag behind Claude Code releases. You can still save. When the underlined JSON is a documented setting value or hook event and isn't a duplicate key, click **Save with errors**.

**Step 4: Allow for delivery time.** Each client receives the update at its next startup or its next hourly polling cycle, since Claude Code fetches the settings on launch and refreshes them every hour during a session.